Code Mode changes what the classifier model sees in Claude Code's auto mode. With Code Mode on, the code that Claude writes goes to the classifier once, before it runs, and the tool calls inside that code don't go to the classifier. Your permission rules still have effect: a `deny` rule can block a call and an `ask` rule can require a prompt. They don't catch everything, though, since Claude can run Bash commands in forms the rules don't match.